A developer of a recruiting tool that screens résumés through the Claude API scattered reuse markers across his requests by feel. Today's date sits at the top of the system prompt, and the savings are disappointing.

Those markers are `cache_control` breakpoints for prompt caching, and their placement needs a design. Caching works by prefix match, so the cacheable part is the leading content that is shared and byte-stable across requests. Dynamic content above a breakpoint, like his date, breaks the cache.

He classifies his inputs by stability: screening instructions are static, and each résumé is unique payload that can never cache. He moves the date below the breakpoint. Many independent conversations share his static prefix, so he sets one explicit breakpoint on it. For agent loops, the robust pattern adds top-level automatic caching for the tail. Last, he checks for known anti-patterns such as switching models mid-conversation.